**Q: Where's the button to download audit logs for our Claude Desktop deployment? I've looked all over the usage page.**

It's on a different page. The **Export** button on **Desktop usage** downloads token and cost data; audit logs are under telemetry settings. You need the Owner or Primary Owner role. In the Enterprise Admin Console:

1. Go to **Organization settings > Desktop 3P > Telemetry & updates**.
2. Under **Compliance**, click **Export logs**.
3. Pick dates within the past 180 days.
4. Click **Export**.

You then get an email with a link to a zipped CSV file of events such as invitations, role changes, and group changes. The link expires after 24 hours. Some changes, such as new API keys, aren't in the file.